G2's MCP server, a plugin on the Claude marketplace, lets AI produce summaries of data from the G2 platform. Its marketplace listing names three subjects that AI can summarize this way. The first is in-market buyer research, the second is competitive interest, and the third is customer sentiment.